**When Anthropic's guide says to skip subagents**

Anthropic's Claude Code subagents guide advises staying in the main conversation for three kinds of work. Sequential, dependent work, where each step needs the full output of earlier ones, is usually cleaner in a single session than in a relay of subagents passing state through files. Same-file edits are another case, because two subagents editing one file in parallel invite conflict. Small tasks, such as a quick fix or a focused question, cost more to delegate than they gain.